`cma-environment` is the Secret in the namespace `cma` that stores the key of the environment `default`. Installing the self-hosted Claude Managed Agents server on Kubernetes creates that environment and fills the Secret:

```bash
helm install cma-server kubernetes/server/chart --namespace cma-server -f cma-server-values.yaml --wait
kubectl -n cma-server logs job/cma-server-environment-default
```

The log command prints one line beginning `filled Secret cma/cma-environment`. Should the first `helm install` fail, `helm uninstall` that release before trying again.